`zoomSdk.cloudRecording(options)` and `zoomSdk.allowParticipantToRecord(options)` are the two recording methods among the Media APIs of the Zoom Apps SDK (`@zoom/appssdk`). The first takes an `action` of `'start'`, `'stop'`, `'pause'` or `'resume'`. The second takes a `participantUUID` that identifies a participant, along with an `action`, which is `'grant'` in the example below.

```javascript
await zoomSdk.cloudRecording({ action: 'start' }); // 'stop', 'pause', 'resume'
await zoomSdk.allowParticipantToRecord({ participantUUID: 'uuid', action: 'grant' });
```